# Retrospective: an invoice-matching run that approved everything

This illustrative write-up concerns a Claude Managed Agents (beta) agent that used dynamic workflows. The agent wrote a workflow of phases, and the run's threads matched invoices to purchase orders. Every invoice came back approved.

**What the printed workflow showed.** The team approved a paid turn to have the agent print its copy of the workflow, then found four defects:

- The audit phase depended on a list of mismatches. That list could be empty, and on this run it was.
- The matching phase returned a count of unreadable invoices that no later phase used or checked.
- The prompt written for the checking agents defined "passed" as "a purchase order number is present", not "the amounts agree".
- Two reviewers were meant to judge independently, but their prompts didn't keep them from each other's files. A run's threads share the session's container and files, so either could read the other's notes.

**First fix.** The team rewrote the reviewer agent's system prompt and called `agents.update()`. That produced a new version under the same ID. The next job still used the old reviewer, because the coordinating agent listed it in `workflows.predefined_agents`, and a listed agent stays at its listed version. The same holds for `subagents.predefined_agents`.

**Second fix.** They updated the coordinating agent and sent the list again with no version. Naming the new version would also have worked. Their own code pinned the coordinator's version, so they changed that pin to the new one, since only sessions that pin no version pick up an update. Sessions created before the change kept the version they started with, so the retest used a new session.